**Every open browser tab polls for fresh numbers**

A fitness chain's developer built a Claude Enterprise adoption page that calls Anthropic directly whenever a regional manager opens or refreshes it. With dozens of managers online on Monday morning, she wonders how much traffic is allowed and considers issuing each region its own key.

The page uses the Claude Enterprise Analytics API, which reports organization-wide engagement, adoption, and cost data. Its default rate limit is 60 requests per minute. That allowance covers all endpoints in the API together, and it applies to the organization, not to each key, so regional keys would all draw on the same 60.

One server-side job that fetches the data and serves stored copies to the managers keeps the request count predictable. If 60 requests per minute is still insufficient for the use case, she can contact the chain's Anthropic account team to discuss adjusting the limit.